Getting outside content into a Zoom Virtual Agent knowledge base takes two moves after the sync mode and OAuth app are in place. The content is first fetched from the external system and reshaped to fit the knowledge base article schema. Articles, tags and categories are then upserted, that is, created or updated, in the knowledge base. The partner-built Zoom plugin for Claude in anthropics/knowledge-work-plugins gives these as steps three and four of its Virtual Agent Knowledge Base Sync Pipeline.